Claude tool use divides decisions between developer and model. The developer declares which operations are available and what shape their inputs and outputs take. Claude decides when to call them and how, choosing on the basis of the conversation. For an engineer integrating it on the Claude API, the work matches any other typed interface and comes down to three steps: define the schema, handle the callback, return a result.